**Worked example: a hand-written assistant turn, then the next exchange**

In the Claude Messages API, an earlier `assistant` message need not have been generated by Claude. The developer can write it. This Python SDK request to Claude Opus 5.6 supplies its own "Hello!" in the middle of the conversation:

```python
message = anthropic.Anthropic().messages.create(
    model="claude-opus-5-6",
    max_tokens=1024,
    messages=[
        {"role": "user", "content": "Hello, Claude"},
        {"role": "assistant", "content": "Hello!"},
        {"role": "user", "content": "Can you describe LLMs to me?"},
    ],
)
print(message)
```

The list ends with a `user` message. The final position is a special case tied to prefilling, where an `assistant` message placed last gives text for Claude to continue.

One run returned a message with the `id` `msg_018gCsTGsXkYJVqYPxTgDHBU`, `type` `"message"`, `role` `"assistant"` and `model` `"claude-opus-5-6"`. Its `content` array held one text block beginning "Sure, I'd be happy to provide...". The `stop_reason` was `"end_turn"`, `stop_sequence` was `null`, and `usage` reported 30 `input_tokens` and 309 `output_tokens`.

Under the default behavior, the next request resends all of these messages, plus the reply and a new question. Message threads, a beta feature, offer another path: the API can hold the conversation so that later requests send just the new messages. Threads are short-lived and best-effort, so the application retains the complete message list in either case.